**Total beginner question: the Claude API price list is all "per token." What is a token, and how do I see how many my request has?**

A token is a piece of text, the unit that a Claude model processes. One passage doesn't have a single fixed token count, because three things affect it: the tokenizer of the model you call, the language of the text, and the kind of content. Claude 4.7 and later models, for example, produce approximately 30 percent more tokens for the same text than earlier models.

To get the number for your request, run it through the Token counting feature and supply the ID of the exact model you plan to use. If you change models, count again with the new ID.